The person who keeps a hospital network's policy folder worries that an AI drafting tool might save its suggestions over the signed-off document.

Under the policy-redraft skill of the `regulatory-legal` plugin in Anthropic's anthropics/claude-for-legal repository, Claude is told never to do that. The skill's output is a Policy Redraft Memo, and it goes into a new file with a clearly marked draft name, or into the matter workspace:

```
[policy-name]-proposed-redraft-[YYYY-MM-DD].md
```

Writing to the source policy document, such as `[policy-name].md`, is forbidden. The skill's first hard guardrail gives the reason: "This is a PROPOSAL, not an edit." The approved file is left unchanged, and the proposal exists as a separate, dated document for the policy owner to review.